# Troubleshooting: archiving a Claude API service account

These entries cover calls to `POST /v1/organizations/service_accounts/{service_account_id}/archive`, the Claude API endpoint that archives a service account (a named non-human identity in an organization).

**The Admin API key does not work.**
This endpoint does not accept Admin API keys. Switch to an OAuth access token with the `org:admin` scope. Such a token comes either from `ant auth login --scope org:admin` or from a workload identity federation rule.

**The response is HTTP 400.**
Look for federation rules that target the service account and have not been archived. A single live rule of this kind is enough for the Claude API to reject the request with 400. Archive each of those rules, or change its target to another service account, and then send the archive request again.

**The response is HTTP 403.**
Read `error.details.error_code` in the response body. Two codes specific to this endpoint share the same status, so the status alone does not tell them apart:

| `error.details.error_code` | HTTP status |
|---|---|
| `api_key_requester_unconfirmed` | 403 |
| `sandbox_egress_restricted` | 403 |

The general HTTP errors that any Claude API method can return may also appear.

**It is unclear whether an earlier request went through.**
Send the request again. Archival is idempotent, meaning that repeating it leaves the result unchanged. If the account was already archived, the call returns the service account with its original `archived_at`.

**`archived_at` shows an older time than the call just made.**
That is the expected result of re-archiving. The timestamp is the one from the first archival, and a repeated call does not replace it.